**Anthropic Python SDK: a `document` block with custom chunks, then the prompt**

`client.messages.create` takes a user message whose `content` list has two entries for this kind of request: first the `document` block holding the chunks with citations enabled, then a text block with the prompt. The `context` string describes the document and will not be cited from.

```python
client = anthropic.Anthropic()

response = client.messages.create(
    model="claude-opus-5-6",
    max_tokens=1024,
    messages=[
        {
            "role": "user",
            "content": [
                {
                    "type": "document",
                    "source": {
                        "type": "content",
                        "content": [
                            {"type": "text", "text": "First chunk"},
                            {"type": "text", "text": "Second chunk"},
                        ],
                    },
                    "title": "Document Title",
                    "context": "Context about the document that will not be cited from",
                    "citations": {"enabled": True},
                },
                {"type": "text", "text": "Summarize this document."},
            ],
        }
    ],
)
print(response)
```